**Two boundaries: what `async_tools` governs and what the API inspects**

Claude Managed Agents offers async tools, a session setting under which an agent continues working while its tool calls are in progress. In a session with several kinds of thread, two separate questions arise. The first is which threads behave asynchronously. The second is which models must support the feature before the session can be created.

**Threads.** One setting on the session applies to the primary thread, to subagents and to the threads of workflow runs. When a call in any of these threads waits on your client, it shows up on the session stream as it comes. Two threads fall outside the setting: the advisor's thread and the thread of an outcome evaluation.

**Models.** At session creation the API confirms that the models involved support async tools. It takes the agent's model with any overrides already applied. It then goes through every predefined agent that the agent lists and checks each one's model, whether or not the session would ever start that agent. The advisor's model is not checked.

| Part of the session | Covered by the setting | Model checked at create |
|---|---|---|
| Primary thread (the agent) | Yes | Yes, after overrides |
| Subagents | Yes | Each listed predefined agent, even if never started |
| Advisor | No | No |

The advisor is therefore excluded on both counts. Consider a coordinating agent with a supported model, two listed predefined agents and an advisor. If only the advisor's model lacks support, the model check raises no objection. If instead one of the two predefined agents runs an unsupported model, the check fails, even though the task at hand would never call on that agent.